# Briefing: The WPF Sample for the Zoom Video SDK on Windows

**Subject.** The WPF option in the UI Integration Guide for Zoom Video SDK Windows, a document in the Zoom plugin of Anthropic's knowledge-work-plugins repository.

**Where WPF fits.** The guide's decision matrix recommends WPF plus C++/CLI for a modern .NET UI, citing XAML and data binding. Teams with an existing WinForms app are pointed to WinForms plus C++/CLI as the natural integration, and those who need cross-platform .NET are advised to consider Avalonia, described as WPF-like but cross-platform. Win32 is the pick in two other cases: for best performance, because the SDK renders directly through the Canvas API, and for a C++ codebase, because it carries no interop overhead.

**How the sample is organized.** The WPF sample lives in the `videosdk-windows-dotnet-desktop-framework-quickstart` folder and consists of two projects.

The first, `ZoomVideoSDK.Wrapper`, is the C++/CLI bridge between C# and the native C++ SDK. It contains `ZoomSDKManager.h` and `ZoomSDKManager.cpp`, and the WinForms sample uses the same project.

The second, `ZoomVideoSDK.WPF`, is the C# application. It has four files:

| File | Role |
|---|---|
| `ZoomSDKInterop.cs` | WPF-specific interop, using BitmapSource |
| `MainWindow.xaml` | XAML layout |
| `MainWindow.xaml.cs` | Code-behind, using the Dispatcher |
| `App.xaml` | Application entry |

BitmapSource is the type WPF uses for video frames, where WinForms uses `System.Drawing.Bitmap`. The Dispatcher is the WPF mechanism for running updates on the UI thread, where WinForms uses `InvokeRequired`. Because the wrapper is shared, these WPF-specific parts sit in the C# project.